# Decision guide: where a support escalation goes

The /draft-response skill in Anthropic's customer-support plugin (knowledge-work-plugins repository on GitHub) gives support agents two escalation routes, each with its own triggers, and one format for writing up the case.

## Take it to your manager

Choose this route if any of the following is true:

- The customer is threatening to cancel or to significantly downsell.
- The customer wants an exception to policy that you have no authority to grant.
- The issue has stayed unresolved longer than the SLA (service-level agreement) allows.
- The customer asks to speak with leadership directly.
- You made an error that needs senior involvement to resolve.

## Take it to product or engineering

Choose this route in these cases:

- A bug is critical and is blocking the customer's business.
- A gap in features is causing a competitive loss.
- The customer's technical requirements are unique and go beyond standard support.
- An integration issue needs engineers to investigate.

## Write it up

The escalation begins with a line holding the customer's name and a one-line summary, and six fields follow:

```
ESCALATION: [Customer Name] — [One-line summary]

Urgency: [Critical / High / Medium]
Customer impact: [What's broken for them]
History: [Brief background — 2-3 sentences]
What I've tried: [Actions taken so far]
What I need: [Specific help or decision needed]
Deadline: [When this needs to be resolved by]
```

Urgency has three listed values: Critical, High and Medium. History is held to 2-3 sentences of background. The "What I need" field asks for the specific help or decision being sought, and Deadline states when the matter has to be resolved.